**Q: My Claude Code plugin has a security agent, a validator and a reviewer. Do the agent colors carry any meaning, or do I just pick favorites?**

The agent-development skill in Anthropic's plugin-dev toolkit gives guidelines that tie the `color` frontmatter field, the agent's visual identifier in the UI, to kinds of work. Blue or cyan is for analysis and review. Green is for success-oriented tasks. Yellow marks caution and validation. Red is for critical and security work, and magenta is for creative and generation tasks.

Under those guidelines, the security agent would get `red`, the validator `yellow`, and the reviewer `blue` or `cyan`. That assignment also follows the skill's advice to choose distinct colors for different agents in the same plugin.